**Zoom Meeting SDK for Windows: what is it, and what language?**

It is a native C++ SDK for embedding Zoom meetings into Windows desktop applications. That description comes from the `zoom-meeting-sdk-windows` skill in the partner-built Zoom plugin, part of Anthropic's knowledge-work-plugins repository on GitHub. According to the skill, the SDK supports a custom UI architecture with raw video/audio data, headless bots (programs that join a meeting without a UI), and deep integration with meeting features. Because it is C++ and Windows-native, the skill's project guidance is built around Visual Studio.